**I've used SurveyMonkey for years and have a lot of surveys. Before I add the plugin to Claude, what does it offer for finding a survey and looking at what's inside it?**

The SurveyMonkey plugin for Claude lists seven lookup tools. For surveys as a whole there are `search_surveys` and `get_survey`. Pages have a singular and a plural tool, `get_page` and `get_pages`, and questions follow the same pattern with `get_question` and `get_questions`. The seventh is `get_question_types`. Apart from these survey and content lookups, the Claude marketplace listing also shows a tool called `get_server_info`. All eight belong to the plugin's set of 20 tools, whose other members build and edit surveys or collect and analyze responses.